A label-copy tool for craft breweries is about to change four settings on its customer workspace. Tomasz, who maintains it, asks which changes also start a record of Anthropic staff access.

That record is Access Transparency, the Compliance API log of access to your data by Anthropic personnel. For a company offering Enterprise Frontier Safeguards (EFS) to customers, each of these actions turns it on permanently for the workspace, new or existing:

- turning on EFS
- turning off Anthropic Human Review
- attaching a bucket
- attaching a customer-managed key

Merely registering a bucket triggers nothing. Tomasz should also expect that Anthropic can refuse to attach a bucket or key while Human Review is on. These rules hold in the organization carrying customers' traffic on Claude Platform, Claude Platform on AWS, and Claude Models on Google Cloud (Anthropic managed).